A debate-practice app alternates turns between the student and Claude, and one tiny Python function wraps either side's text as a message. With version 2.0.0 of the Anthropic Python SDK, the type checker rejects its return statement although debates run normally.

In v2, `MessageParam` is a union with one type per role. The function returned `{"role": role, "content": text}`, and because `role` could hold either value, that dict matches no member of the union. The problem affects type checking only. Building the dict for one role at a time resolves it:

```python
def to_message(role: Literal["user", "assistant"], text: str) -> MessageParam:
    if role == "user":
        return {"role": "user", "content": text}
    return {"role": "assistant", "content": text}
```

Each branch now spells its role as a literal, which lets the checker match it to `UserMessageParam` or `AssistantMessageParam`.